An organiser running a workshop or event may need one form that both gathers attendees' details and takes their payment. The Paperform plugin for Claude builds that registration form and holds off publishing it until the user confirms. Asking for a "registration form with payment" calls on the skill that does this, which is named event-registration-with-payment.